An intern thinks the road trip planner quickstart in anthropics/claude-quickstarts would give richer itineraries if the agent could browse the internet, and drafts a change to turn that on. The project's CLAUDE.md lists the opposite as an invariant: `web_search` and `web_fetch` stay disabled on the agent. The app exists partly to demonstrate Claude Managed Agents vault credentials, where the planner calls the National Park Service and Windy APIs with keys it never holds. According to the CLAUDE.md, with those two tools on, the model answers from the open web and the vault demo proves nothing. Keeping both tools off means the planner's information comes through the two vendor APIs, which is the behavior the quickstart sets out to show.